**Strip or `drop_block` for a retained compaction scheme**

A thinking strip and `drop_block` are the two ways to keep client-side keep-tail or background compaction on Claude models with preserved thinking, such as Claude Fable 5.2. The strip removes thinking from the retained turns in application code and must be deterministic and recorded. `drop_block` is a value of one request field that has the failing blocks dropped. Their effect is equivalent, since both lose the same reasoning; the strip is explicit, while `drop_block` is shorter to write. Setting the field in production enforces the check on every request carrying it, so other history edits should be fixed first.